A tunnel route, the path along which the proxy of a Claude Enterprise MCP tunnel forwards a request to an MCP server, can be called by Claude on behalf of any member. The tunnel doesn't authenticate to your MCP servers. If only some members should use a particular server, restrict access on that server itself. Each server behind the tunnel should also require OAuth sign-in.